Farmers using a crop-scheduling assistant on Claude Opus 5.5 occasionally get advice that seems to follow last week's instructions. Every request returns successfully, and the team wants evidence from live traffic without altering what the model sees.

One possible cause is a silent prefix check failure. If `system`, `tools`, or an earlier message changed after Claude produced a thinking block, the block fails. On Claude Opus 5.5, Claude Fable 5.1, Claude Sonnet 5.5, and Claude Haiku 5.5, with `prefix_mismatch_behavior` unset, the request might get no error, and the failing blocks reach the model. To spot them on the Claude API:

1. Send the beta header `thinking-binding-controls-2026-08-01`.
2. Keep `prefix_mismatch_behavior` unset.
3. Log `input_transformations` from every response.

The header only adds that array to the response, and the model's input stays the same. Each failing block that got through appears as a `thinking_mismatch_allowed` entry.